Looking for token counts under `delta` is a mistake to avoid when parsing a Claude API stream over raw HTTP. In the Server-Sent Event below, only the stop reason is placed within `delta`; the usage object stands beside it at the top level.

```
{"type":"message_delta","delta":{"stop_reason":"end_turn"},"usage":{"output_tokens":12}}
```

The paths are therefore `delta.stop_reason` and `usage.output_tokens`, and the event that holds both is `message_delta`.